**Decision guide: finding content with the Notion connector**

The Notion connector in the Claude marketplace offers more than one route to material in a Notion workspace. Of its 24 tools, all prefixed with `notion-`, several are named for searching, fetching, or listing. This guide sorts them by the kind of need that each name suggests.

**When there is a question to answer.** The connector's listing describes finding answers in the workspace as a key feature: it searches pages and databases, and the answers are grounded in the team's knowledge. The general search tool is `notion-search`, and `notion-fetch` appears beside it in the tool list.

**When the material is a memory.** A separate tool, `notion-memory-search`, has memory in its name. It is listed apart from `notion-search`.

**When a set of pages is wanted rather than an answer.** Four tools list pages, each named for a different category:

- Recent pages go with `notion-list-recent-pages`.
- Favorite pages go with `notion-list-favorite-pages`.
- Shared pages go with `notion-list-shared-pages`.
- Private pages go with `notion-list-private-pages`.

Two sample requests show the split. A user who asks Claude what the team's pages say about a launch plan is posing a question, which matches the search feature that draws on pages and databases. A user who wants to see favorite or recent pages is asking for a category of pages, which matches the names of the four `notion-list-` tools.